A freelancer, Kwame, needs help today with a single job: resizing product photos on a Netlify site. He has seen that a Claude Code add-on for Netlify covers databases, forms, storage and much more, and he wonders whether all that material is pulled in when he only cares about images.

In the Netlify Skills plugin for Claude Code, each of the 12 skill references is loaded on demand, when it is relevant. Kwame can ask, "Configure image CDN transforms for responsive thumbnails," and Claude draws on the relevant skill. The plugin's marketplace listing says this on-demand loading gives Claude "precise guidance on modern Netlify patterns, APIs, and best practices." When Kwame later turns to edge functions or Netlify DB, the skill for that topic is loaded once it becomes relevant.